Home, Add-ins is the path in Excel on Windows, and Tools, Add-ins is the path in Excel on Mac. An employee whose admin has already deployed the Claude add-in through the Microsoft 365 Admin Center follows the path for their platform, activates the add-in, and signs in. Once that is done, the employee can begin using Claude for Excel in a workbook.